# How computer actions appear in the Claude API

The computer use tool lets Claude operate a desktop through screenshots, mouse input, and keyboard input. Its `computer_toolset_20260801` version is a client toolset: one entry in `tools` that expands into several member tools, all executed by your application. Some models, such as Claude Opus 5.5 on the Claude API, accept only this version and return a 400 error for earlier ones.

```json
{"type": "computer_toolset_20260801"}
```

That entry supplies 17 members: `screenshot`, `zoom`, `left_click`, `right_click`, `middle_click`, `double_click`, `triple_click`, `left_click_drag`, `mouse_move`, `left_mouse_down`, `left_mouse_up`, `cursor_position`, `scroll`, `type`, `key`, `hold_key`, and `wait`.

Declaring the tool also changes the system prompt. The API generates one specific to computer use, resembling the ordinary tool use system prompt, whose opening tells Claude that its functions include access to a sandboxed computing environment. Anything you pass in `system` is still honored and becomes part of the combined prompt.

Each action arrives as a `tool_use` block. The member goes in `name`, the block carries `"toolset_name": "computer"`, and `input` contains that member's parameters alone, without an `action` field. A shift+click looks like this:

```json
{
  "type": "tool_use",
  "id": "toolu_01Qg8m3XqC5aRy7tD2eS4jUg",
  "name": "left_click",
  "toolset_name": "computer",
  "input": { "coordinate": [500, 300], "text": "shift" }
}
```

Route such blocks on `toolset_name` and `name` together. The `toolset_name` value is what identifies a computer action, and the name alone is unreliable for two reasons: a custom tool in the same request may reuse a member's name, and a later toolset version may introduce more members.